**Content specifications and edge cases compared in the `design-handoff` skill**

Of the five areas that the `design-handoff` skill expects in a developer handoff, two deal closely with the data and text on a screen. The skill, found in the design plugin of Anthropic's GitHub repository anthropics/knowledge-work-plugins, lists the five as visual specifications, interaction specifications, content specifications, edge cases and accessibility. The third and fourth are set side by side below.

| Content specifications | Edge cases |
|---|---|
| Character limits | Minimum/maximum content |
| Truncation behavior | International text (longer strings) |
| Empty states | Slow connections |
| Loading states | Missing data |
| Error states | |

The left column has five items and names what the spec must define for the interface: how many characters are allowed, how text is cut off, and what appears when a screen is empty, loading or in error. The right column has four items and names conditions that the design may meet: very little or very much content, international text with its longer strings, a slow connection, and data that is missing.

A separate list in the skill overlaps with the left column. The principle "Show all states" asks for seven states to be specified, namely default, hover, active, disabled, loading, error and empty. Loading, error and empty appear both in that principle and under content specifications. Default, hover, active and disabled are named by the principle but are absent from both columns of the table.